**The archive lands before the log copy is finished**

An engineer has saved logs from a compromised MCP tunnel in Claude Enterprise but hasn't yet moved them anywhere when the Owner reports that the tunnel is archived. Stopping the stack takes priority, so the engineer runs the stop commands and copies whatever remains right afterward. The copy can be postponed but not dropped: the destination is a safe system, since sensitive data can be present in files such as `~/tunnel-logs.txt`.